**How do I tell whether a file can be downloaded?**

*Quick one: my app shows a download button next to every file from the Claude API's file list. I figured anything listed can be fetched. True?*

Not necessarily. Look at `downloadable` in each FileMetadata object, the per-file record that List Files (`GET /v1/files`) returns in its `data` array. This boolean states whether the file can be downloaded. It's optional, and its default is `false`, so a file isn't downloadable merely because it shows up in the list. Show your button only when the value is `true`, and treat a missing field as `false`.